**Complex automation for non-technical users**

Putting complex automation within reach of people who are not technical, without giving up enterprise-grade flexibility and security, is the purpose for which one Europe-based software company uses Claude in Amazon Bedrock. That company is Tines, a medium-sized business whose orchestration and automation platform lets security and IT teams build their most important workflows, run them and monitor them.